**`/proc/self/mem` write at Claude Code startup**

`/proc/self/mem` is the path of a process's own memory, and Claude Code writes to it once as it starts on Linux SSH hosts and in WSL. Claude Desktop v19.28495.1 (2026-12-15) introduced this for third-party (3P) installs without the Admin Console. If an organization's endpoint security reports the write, the action to take is to allow it for Claude Code.